Voice, in the enforcement model of the Brand Voice plugin (built by Tribe AI for Claude Cowork), is WHO the brand is. The term covers the brand's personality, values and identity, and the plugin's brand-voice-enforcement skill suggests thinking of it as the brand's character. Voice never changes, whatever the channel, the audience or the type of content being written.